The top-level `usage.input_tokens` and `usage.output_tokens` fields of a Claude Messages API response leave out compaction work. With threshold compaction enabled (beta `compact-2026-01-12`, automatic summarization at a token trigger), they add up only the non-compaction iterations. A response might report 23,000 input and 1,000 output tokens at the top level even though its `compaction` iteration used a further 180,000 input and 3,500 output tokens. Total consumed and billed tokens come from summing every entry in `usage.iterations`.